Whether a student's response on a math check routes prior-grade or on-grade depends on the prerequisite understanding the check assumes and on what sets the standard's demand apart at the current grade. The teacher guide explains those two points, and how they decide the routing, in two to three sentences. Anthropic's `k12-check-for-understanding` skill, in the `anthropics/k12-teacher-skills` GitHub repository, places that explanation in a callout headed "Progression & coherence context", directly after the Focus callout.